**I'm about to save our first monitoring credential on the Claude's connectors tab in Claude Tag. I assumed it would sit idle until I assign it to a channel. Is that how it works?**

That assumption is wrong for a first credential. The first credential you add for a service on the **Claude's connectors** tab applies in all of Slack as soon as you save it, which means every channel of every paired workspace. If you intend it for only one channel, add it another way from the start. You can put it in a bundle (a group of access items) whose **Where it applies** list holds only that channel, or add it from the channel's own page under **Claude's access**.